Texting a new lead within minutes, getting Plaud, Fathom or Fireflies call notes into a CRM (customer relationship management system), creating a deal as a Calendly meeting is booked, and keeping track of PandaDoc and Docusign proposals are four jobs that one Claude plugin claims to cover. The claim comes from the plugin's listing on the Claude marketplace, where it appears under the name Zapier for Sales.